# What registry-browser does and what it leaves to others

The registry-browser skill is part of the Legal Builder Hub plugin in Anthropic's anthropics/claude-for-legal repository. It helps a user look through registries, which are collections of community legal skills, each skill defined by a `SKILL.md` file. Three comparisons show where its job ends.

| Topic | What registry-browser does | What it does not do |
|---|---|---|
| Installing | It browses, and lists [Install] as an option beside each match. | It does not install anything; the skill-installer skill installs. |
| Quality | It shows the `SKILL.md`. | It does not rate or review skills; the user judges. |
| Reach | It searches the watched registries. | It does not search the whole internet. |

The user's judgment rests on two views. The first is the results list, which states how many skills were found across how many registries. Each match gives the skill name, the registry it came from, its description from the frontmatter (the metadata block that opens a `SKILL.md`), and two options, [View full SKILL.md] and [Install]. The second is the preview. When the user picks "view full SKILL.md", the skill directs Claude to fetch and display the entire file, so the user reads it before deciding to install and meets no surprises.

As for reach, the one default registry is lpm-skills, which holds 14 practice-agnostic legal project management skills and which the skill calls a "Good starting point." Room is left for more registries as the ecosystem grows.